**When the person who made the key resigns**

The primary owner of a veterinary clinic chain's Claude Enterprise organization is leaving next month. She created the credential that a scheduled job uses to update Claude's instructions in each clinic's Slack channel, and the developer fears the job will break on her last day.

It won't. The job calls the Claude Tag API (beta, Claude Enterprise only), which configures Claude Tag, meaning Claude working as a teammate in Slack. It authenticates with an Enterprise Admin API key. That key belongs to the organization, not to its creator, so it keeps working after she leaves.

Two rules come with that: don't share the key, and don't check it into source control. Anthropic's Python samples read it from the `ANTHROPIC_API_KEY` environment variable, so no key appears in the code:

```python
client = anthropic.Anthropic()

workspaces = client.beta.organization.claude_tag.slack_workspaces.list()
```